Nadia had just taken over finance at a venture firm with several funds and legal entities. Her days went to incoming invoices, sign-offs and decisions about which fund should carry each cost, and she wanted to know whether she could question those records from Claude.

Her firm keeps them in Ceviche, a finance operations platform for venture funds and fund administrators. It covers bills, approvals, and allocations across funds and entities. Ceviche is listed as a plugin in the Claude marketplace, described there this way: "Ask questions about your fund's bills, approvals and allocations in Ceviche. Read-only."

The listing page has an "Add to Claude" link. For Nadia, the read-only condition sets the scope: the plugin is for asking about her fund's records, and it does not alter them.